**I'm new to this. How do I get Claude started on a VillageSQL extension from scratch?**

Install the VillageSQL Skills plugin from the Claude marketplace, then invoke its vsql-extension-builder skill with a description of what you want. The listing gives this example, which starts the full 7-phase workflow from scratch:

```
/vsql-extension-builder Build a JSON path query extension for MySQL
```

The workflow begins automatically at Phase 0. In that phase you describe your extension and confirm your environment. VillageSQL is MySQL with extensions, so the prompt names MySQL as the target.